**Q: Any Claude Platform docs meant for an AI to read instead of a person? Which do I use?**

Two resources are optimized for AI ingestion, meaning that they are intended to be taken in by a model. The Claude Platform documentation offers them in addition to its learning resources, such as the Courses and the Claude Cookbook.

The first is the "API primer for Claude ingestion", a concise API guide meant for Claude, at https://platform.claude.com/docs/en/claude_api_primer. The second is llms.txt, a documentation index optimized for large language models (LLMs), at https://platform.claude.com/llms.txt.

Choose the API primer when Claude needs a compact guide to the API. Choose llms.txt when a model needs an index of the documentation.